**Q: Query tools in the PostHog connector for Claude: there are two, correct?**

Correct. The Tools list on the PostHog connector's Claude marketplace page opens with two query tools:

- `query-run`
- `query-generate-hogql-from-question`

They appear alongside the listing's statement that analytics can be queried using HogQL or natural language. One more tool has "query" at the end of its name, `insight-query`, and another, `insight-create-from-query`, also contains the word, but both carry the `insight-` prefix and sit with the insight tools. The two whose names begin with `query-` are `query-run` and `query-generate-hogql-from-question`.